Watching an agent work in a browser on a self-hosted Claude Managed Agents server takes a session page, which updates after you send a message in the box at its bottom. You get that page by clicking **Start session** on an agent's page, selecting an environment, and clicking **Create session**. The agent itself comes first: under **Agents** in the console's sidebar, click **Create agent**, choose a starting point like **Blank agent**, name it, and confirm with **Create agent**.